**Two engineers discuss escalating a Claude Haiku 5.5 refusal to Claude Sonnet 5.5**

*Mara:* Our ticket tagger runs on Claude Haiku 5.5, and it declined a request today. Can I add `fallbacks` so another model takes over?

*Dev:* Not on that model. It has no server-side fallback, so a list gets a 400 error and `fallbacks: "default"` leaves the request declined. There's no fallback credit either, so our own retry pays full price to write the new model's cache.

*Mara:* Then I'll resend the same body to Claude Sonnet 5.5.

*Dev:* It will validate that body like any fresh request. We force tool use, which Claude Haiku 5.5 accepts and Claude Sonnet 5.5 rejects, so that has to change. Set `model` to the ID on our platform, use one of the new model's levels for `output_config.effort`, and confirm support for any async tools.

*Mara:* What about the earlier `thinking` and `redacted_thinking` blocks?

*Dev:* With no credit token, we may keep or strip them. Keep them when the new model can read them, and some models do read Claude Haiku 5.5's blocks. If a model can't, the API drops them, returns no error and doesn't bill them.

*Mara:* Does that carry over to our Claude Opus 5 service?

*Dev:* Partly. A permitted fallback model can never read the thinking of the model that declined, so it answers without that reasoning. Still, a retry with a credit token has to send the blocks unchanged or the match fails. Server-side and client-side fallback take care of the blocks themselves.